Authors of Claude Code mods, the plugin extensions that can provide nouns for other mods to call, can see which mods call one of those nouns in `/plugin`, where version 2.1.333 added the `Used by` row. An author who wants a noun's method to stream declares it as `async function*`. Declaring a second parameter without a default value gets it `{ signal }`. These streaming methods were also new in 2.1.333.